**The campus may already have a deal**

A civil engineering professor wants Claude for his five-person bridge monitoring group. He vaguely recalls an all-staff message about the university signing something with Anthropic, but setting up his own subscription seems quicker than finding out.

He should check with his institution first. The Claude Team plan for scientists, a discounted Team subscription, is meant for small research groups whose institutions don't have an enterprise agreement in place. If his campus has a Claude agreement, the person to contact is its account administrator.

Should it turn out that no agreement exists, he can apply for the plan as principal investigator. And if the university as a whole is interested in Claude Enterprise, it can contact Anthropic at claude.com/contact-sales, and a member of Anthropic's team will get in touch.